**Q: Filling a model dropdown for Claude Managed Agents. What exact strings go in, and do any need a date suffix?**

Two carry a date: `claude-opus-4-5-20251101` and `claude-haiku-4-5-20251001`. The Claude Managed Agents beta supports these IDs, grouped by family:

- Opus: `claude-opus-5-6`, `claude-opus-5-5`, `claude-opus-5`, `claude-opus-4-8`, `claude-opus-4-7`, `claude-opus-4-6`, `claude-opus-4-5-20251101`
- Sonnet: `claude-sonnet-5-6`, `claude-sonnet-5-5`, `claude-sonnet-5`, `claude-sonnet-4-6`
- Haiku: `claude-haiku-5-5`, `claude-haiku-4-5-20251001`
- Fable: `claude-fable-5-2`, `claude-fable-5-1`, `claude-fable-5`
- Mythos: `claude-mythos-5-2`, `claude-mythos-5-1`, `claude-mythos-5`, `claude-mythos-preview`

That makes twenty entries. The chosen ID goes in the agent's required `model` field, either as a string or as the `id` of a model object.